**When a Claude Managed Agents session runs out of budget halfway through editing a repo, are the files and conversation gone? And what do I send to wake it up?**

Nothing is lost. Once the session's list cost (its usage priced at public list rates) reaches the cap, the platform stops issuing new model requests and the session goes `idle` with `stop_reason: budget_reached`. That is a pause, not the irreversible `terminated` state, and both the history and the sandbox are preserved.

There is no event that wakes it. A `user.message` returns a 400 at the cap. Update the budget instead: change the cap to a value above the consumed list cost, or remove it with `budget: null`, which is one-way. Either update resumes the paused work automatically.